Oluwaseun tests an internal HR assistant by checking whether each reply matches his answer key word for word. Good replies keep failing because they use bullet points or add a helpful sentence.

A model acting as judge suits this better. In the end-to-end evaluation of the Claude Cookbook guide "Retrieval augmented generation" (published July 2, 2024), Claude 3.5 Sonnet compared each Generated Answer (the system's output) with a Correct Answer (the reference) and graded on substance, not wording. Different phrasing or extra detail still earned a correct mark under two conditions: nothing contradicted the Correct Answer, and no critical information was missing. One longer, more verbose answer on advantages such as cost, speed and transparency passed because it covered every main point.

Oluwaseun keeps his answer key as the set of references and has a judge model apply those same two conditions in place of string matching.